**Q: What does ralph-loop's hook output to stop Claude Code from exiting and send the prompt around again?**

A JSON object built with `jq -n`. When the loop should continue, the ralph-loop plugin's `hooks/stop-hook.sh` prints three fields and then exits 0:

```bash
jq -n \
  --arg prompt "$PROMPT_TEXT" \
  --arg msg "🔄 Ralph iteration $NEXT_ITERATION" \
  '{
    "decision": "block",
    "reason": $prompt,
    "systemMessage": $msg
  }'

exit 0
```

The `"decision"` field is `"block"`. The `"reason"` field carries `PROMPT_TEXT`, the prompt taken from the markdown body of the state file `.claude/ralph-loop.local.md`. The `"systemMessage"` field is "🔄 Ralph iteration $NEXT_ITERATION", where `NEXT_ITERATION` is the incremented counter. This output blocks the exit and feeds the prompt back.